Over a few years, a freelance illustrator has changed insurers twice and used clinics in two different hospital systems. He asks whether his information can come from all of these kinds of places, and whether he will need to phrase a question one way for the insurer's data and another way for the clinic's.

The Flexpa connector for Claude addresses both points. According to Flexpa's listing in the Claude marketplace, the records it retrieves come from major payers, provider organizations and health information networks, which spans the insurance side and the doctor's-office side of care. Those records are normalized, meaning brought into a consistent form, so that the same questions work across sources. Once he authorizes access, Flexpa returns one normalized FHIR record, and a question such as which medications he has been prescribed is asked the same way whichever source supplied the data.